**When no request path bills right after an operator swap**

Consider a Linked billing (beta) app in which only customers' own access tokens can bill. Its developer replaces the operator service account, the account that bills linked customers. Soon afterward, the customer tokens already held stop billing, requests as the previous account stop too, and the replacement account can't bill with its own credential. Had the app allowed that credential, the replacement could have kept billing linked customers. What removes that path is turning off operator-only authentication.